**What exactly goes in the scope when a customer on the deprecated billing scope re-approves? I want them to end up with their own tokens.**

Ask for this:

```
billing:attribution offline_access
```

In Linked billing (beta, part of Claude Platform OAuth), a customer who approved only `org:billing_attribution` gets their own tokens by approving your app again with those two scopes. Leave the deprecated scope out, since combining it with either one gets `invalid_scope`. Two things must be in place before the approval. On the app's **Permissions** tab in the Claude Console, both `billing:attribution` and **Offline access** need to be on. The app also needs a default workspace, which is where requests made with a customer's own access token run.